**Q: Each new hire means someone clicking through settings by hand, and finance keeps asking for usage numbers. Can software do this kind of admin work on Claude Platform?**

Yes. Give the program an Admin API key or an admin token, the credentials that let software manage an Anthropic organization. What the program can do depends on which credential it holds. The work is spread over several APIs: the Admin API manages members, invites, and workspaces, the Compliance API serves activity records, and the Usage and Cost Analytics API reports usage and cost, which covers finance's request. For onboarding, note that in a Claude Console organization only a token with the `org:admin` scope can invite members by default. An Admin API key can't call Claude.